Which of 900 lawyers and paralegals deserve a closer look? A developer building an internal cost tool for a law firm on Claude Enterprise started by checking everyone's spending cap one person at a time, and most of the answers were uninteresting.

The better order uses two APIs. Begin with the cost endpoint of the Usage and Cost Analytics API, which reports the organization's spend across a date range and can group it by member. That result shows who is worth examining. Then call the Spend Limits API for those people: `GET /v1/organizations/spend_limits/effective` returns the limit that applies to each of them.

The Spend Limits API serves Claude Enterprise organizations only, not Claude Platform (Claude Console) organizations. It needs an Enterprise Admin API key with `read:spend_limits` for this `GET` call, and the cost endpoint also requires `read:analytics`.